Screenshots of settings pages are how a construction firm currently documents its Claude Enterprise setup. A developer wants a generated wiki page that shows the organizations, the roles, the groups, and the settings in effect, refreshed by a script.

The Compliance API has endpoints for all four, and one scope covers them: `read:compliance_org_data`. It applies to organizations, roles, groups, and effective organization settings. The scope is carried by a Compliance Access Key, which the primary owner or an organization owner creates in claude.ai. A Console Admin API key gets a 403 from these endpoints.

One boundary affects the wiki's design. Groups fall under `read:compliance_org_data`, but group members and users fall under a different scope, `read:compliance_user_data`. If the page should also list who belongs to each group, that part needs `read:compliance_user_data`.